The flagless form of `ant auth print-credentials`, in the `ant` command-line tool for the Claude API, writes out the complete credentials JSON. That output is not a token and does not belong in an HTTP header. A request whose `Authorization` header holds it yields an empty response or an HTTP/2 protocol error. Headers are always built with the `--access-token` flag, which prints the bare token:

```sh
# Wrong: inserts the whole JSON document
-H "Authorization: Bearer $(ant auth print-credentials)"

# Right: inserts only the token
-H "Authorization: Bearer $(ant auth print-credentials --access-token)"
```